# Predict the outcome: four situations in Claude Managed Agents

Each situation concerns a model change in Claude Managed Agents (beta). Decide what happens, then read the result.

**1. A team sees a retirement date on the Model deprecations page and waits for its agents to be upgraded.**
Result: no upgrade arrives. Claude Managed Agents doesn't move agents to a newer model, so the team has to make its changes before that date.

**2. An agent is managed with `ant apply`. An engineer changes its model with a one-off API request, and a colleague runs `ant apply` the following week.**
Result: `ant apply` refuses to run, because the agent was updated another way. The `model` object should have been placed in the agent's file.

**3. An agent's `multiagent` block has the `coordinator` type. To swap the advisor (the second model that the agent consults), an update sends the block's type and the advisor and omits the rest.**
Result: each omitted setting takes its default. For this type, the update should carry the whole block as retrieved, with the advisor's new model. The short form is meant for the `multiagent_20261001` type.

**4. Agent A lists agent B. After B gets a new model, A is updated so that its list references B's new version. A scheduled deployment runs A, and nobody touches it.**
Result: the deployment keeps A's old version. Changing A's list was itself an update, so A received a new version. A's scheduled deployments, its version pins and any agents that list A must each be moved to that version, and the same applies to every agent updated along the way.

On Amazon Bedrock, parts of this behavior don't apply as written.